As a joke, an intern at a quiz app company writes a three-line program that always picks the longest multiple-choice option. It scores far better than random guessing on the team's model tests, and his manager, Ronan, stops laughing.

The audit guide of Anthropic's eval-audit-and-sweep skill (anthropics/cwc-workshops repository) calls such patterns annotation artifacts: surface features that let a trivial baseline score well without solving the task. The check asks whether the answer can be guessed from the question's length, its keywords or the ordering of multiple-choice options alone. The guide recalls that natural-language inference datasets have famously leaked the label into the wording of one side of the pair, so a model that never saw the other side scored far above chance. If a no-op or majority-class baseline scores well above chance, the eval is at least partly measuring the artifact.